To limit which Google Kubernetes Engine (GKE) cluster or node pool may obtain Claude API access, use the project, zone, and instance details inside the Google-signed token. A `format=full` token from GKE supplies them as `google.compute_engine.project_id`, `google.compute_engine.zone`, and `google.compute_engine.instance_name`. A Common Expression Language (CEL) expression tests them:

```text
claims.google.compute_engine.project_id == "my-project"
```

In Anthropic's Workload Identity Federation (WIF), such an expression goes in the federation rule's `condition` matcher.